A fitness coach records short talking clips and wants word-highlighting captions baked into the picture without typing them by hand.

`quickdesign video subtitle <video>` in the QuickDesign CLI (`@quickdesign/cli`) burns karaoke-style auto-subtitles into a video. It uses ElevenLabs ASR (automatic speech recognition) together with libass, and the QuickDesign CLI's README puts the cost at about $0.03 per minute. She can pass a file from her own disk, because local files are auto-uploaded to R2.

```bash
quickdesign video subtitle ./workout.mp4 --style tiktok --wait -o ./workout-subtitled.mp4
```

The `--style` choices are `default`, `tiktok`, `minimal`, `karaoke` and `reels-pop`. The default preset is Montserrat 65px bold, 5 words per line, bottom-positioned, with a yellow highlight. Further options are `--language`, `--font-name`, `--font-size` and `--position`.